**Retrieve a Message Batch with curl**

Retrieve a Message Batch, from the Claude API's beta reference, can be called from a shell with curl against `api.anthropic.com`. The command places the batch ID from `$MESSAGE_BATCH_ID` in the path, sets `anthropic-version` to `2026-10-21`, and passes the API key from `$ANTHROPIC_API_KEY` as a bearer token in the `Authorization` header.

```bash
curl https://api.anthropic.com/v1/messages/batches/$MESSAGE_BATCH_ID \
    -H 'anthropic-version: 2026-10-21' \
    -H "Authorization: Bearer $ANTHROPIC_API_KEY"
```